**Q: Got a `session.error` event mid-turn on Claude Managed Agents (async tools enabled, Python). Is the session finished at that point?**

Not necessarily, so don't leave the loop. With async tools, the agent writes scripts that call its tools and Anthropic's servers run them, and those scripts can stay open after a `session.error`. Report the text in `event.error.message`, then go on reading events. The signals that do end the turn are a `session.status_idle` whose `stop_reason.type` isn't `requires_action`, and `session.status_terminated`.

```python
for event in stream:
    if event.type == "session.error":
        print(f"Session error: {event.error.message}")  # keep reading
    elif event.type == "session.status_idle" and event.stop_reason.type != "requires_action":
        break
    elif event.type == "session.status_terminated":
        break
```